Constants specific to system messages sit under the system message classes in Claude API Ruby SDK v2 (API version `2026-10-21`), while the `Role` enum modules stay as they were. Beta code that referenced the removed `BetaMessageParam::ClearAt` should write `Anthropic::Beta::BetaSystemMessageParam::ClearAt`. For what a system message contains, beta code uses `Anthropic::Beta::BetaSystemMessageParam::Content` and non-beta code uses `Anthropic::SystemMessageParam::Content`.